Helen handles brand names and nothing else for a cosmetics company. She has no use for patent or software-license tools and does not want to answer questions about them.

In the ip-legal plugin from Anthropic's claude-for-legal repository, the IP areas a user picks during the cold-start interview (the first-run setup) determine which skills are enabled:

- Trademark: `/clearance` and `/cd`
- Patent: `/fto` and `/infringe`
- Copyright: `/takedown`
- Open source: `/oss`

The choice comes in Part 1, where Claude is told to ask which IP areas the user actually works in. If Helen picks only trademark, she gets `/clearance` and `/cd`, and the patent, copyright and open source (OSS) interviews are skipped entirely. A colleague who handles both patents and open source would pick those two areas and get `/fto`, `/infringe` and `/oss`.